`channel_id` and `thread_id` sit inside the `slack` object, which describes a Claude Tag session's Slack conversation in the Compliance API's `GET /v1/compliance/apps/sessions/remote`. `channel_id` is Slack's identifier of the channel, such as `C0456EFGH`, or of the direct message, such as `D0789JKLM`. `thread_id` is the `ts` of the thread's first message, such as `1700000000.000100`, which Slack and the Activity Feed name `thread_ts`. It is unique only within `channel_id` and is null when the conversation is a whole channel or direct message.